A county investigator has a signed warrant on his desk covering records held by Anthropic, the company behind Claude. His email draft mentions the warrant in a sentence, and he plans to keep the paper in his file until somebody asks to see it.

Anthropic asks law enforcement agents to attach any relevant documentation to the emailed request, and gives a subpoena or a warrant as examples. The investigator should scan the warrant and attach it to the same message that carries his agency details, contact information and description of the legal inquiry. This route is open to agents authorized to gather evidence in connection with an official investigation. With or without attachments, Anthropic PBC discloses account records solely in accordance with its Terms of Service and applicable law.